# Four Principles for Writing Prompts to Claude

A prompt is the set of instructions that a person gives to Claude, Anthropic's AI model. Claude works best when those instructions are clear and specific. If a prompt isn't producing a helpful answer, the prompt itself is a practical place to start, because its wording can be made clearer and its request more specific.

The Claude Help Center sets out four principles to keep in mind when crafting a prompt:

1. Explain the ask simply and clearly.
2. Include as much context as possible.
3. Break complex requests down into substeps.
4. Give Claude feedback.

The first principle concerns the ask, meaning the thing that the writer wants Claude to do. It should be stated in simple, clear terms. "Help with my garden" names a topic and leaves the task open. "List five vegetables I can plant in a shaded bed this spring" states the task in one plain sentence and says what the answer should contain.

The second principle concerns the information around the ask. A prompt for Claude should carry as much context as the writer can supply. For the gardener, that might mean the size of the bed, how many hours of sun it gets, the local climate, and what failed to grow there last year. A simple request and a large amount of context fit together in one prompt: the request stays short and direct, and the background sits beside it.

The remaining two principles cover larger jobs and later turns. Substeps apply when a request is complex, and feedback applies once Claude has replied and the writer wants something different.